A junior analyst at a small research shop has finished modeling a company and now needs the pictures for the firm's first report on that stock. She wants to know how many charts to expect and whether they will be sharp enough to print.

Anthropic's GitHub repository anthropics/financial-services includes an equity-research vertical plugin, a bundle of skills, slash commands and data connectors for that line of work. One of its skills is initiating-coverage, and that skill's Task 4 is called Chart Generation. Its stated purpose is to generate 25-35 professional financial charts for the report. The deliverable is a set of 25-35 chart files in PNG or JPG format at 300 DPI. The range comes from 25 required charts plus as many as 10 optional ones.